How much does the platform have to go on when it judges a function whose code lives in someone else's app? A developer of a library circulation system asks this while exposing a function to a support agent and letting the server screen each call. In Claude Managed Agents (beta), the function is a custom tool, which the application runs, and server screening is the `auto` permission policy: the server allows the call, denies it, or asks for approval.

Under `auto`, the server relies on the custom tool's name and description, so the description should say what the tool changes. A tool named `add_ticket_note` does this with "Add an internal note to one support ticket and return the note ID." The library's tool gets the same treatment: "Extend the due date of one loan and return the new date."